For a year, a grant-writing assistant has run on a single workspace API key that handles streamed drafts, uploaded reference documents, Skills, and agent sessions. The team is moving to short-lived tokens and fears losing one of those capabilities in the switch.

With Workload Identity Federation on Claude Platform, a federation rule exchanges an identity provider's JWT for an Anthropic access token, and the rule's `oauth_scope` sets what the token can call. The like-for-like choice is `workspace:developer`, which matches the access of a workspace API key in the same workspace. It grants all non-administrative Claude API endpoints in the rule's workspace:

- Messages, including streaming and token counting
- Models
- Managed Agents and their sessions
- Files
- Skills

Administrative requests are outside this scope and return HTTP 403. During the migration, `ANTHROPIC_API_KEY` must be unset, because it overrides federation entirely.